Spend falls the week after prompt caching is added to one service, but three other services call the Claude API with the same key. Nothing in the report shows whether the drop came from the caching change or from quieter traffic elsewhere. This is the failure mode of post-cutover confirmation, the per-project Usage and Cost Analytics API read that verifies savings after a change ships: a shared key mixes the projects together, so the result cannot be credited to any one of them. A dedicated key or workspace for the project removes the ambiguity.